Imagine that an agent generates a report in `/workspace` on a Docker Compose stack of self-hosted Claude Managed Agents that was rolled back to 0.16.x. Once the sandbox stops, the report is gone. The cause is missing volume support: 0.16.x and all earlier releases don't mount session volumes, so a new file's lifetime ends with the sandbox that it was written in.